**`context_token_threshold` set to 5,000 for a support-ticket agent**

`context_token_threshold`, the `compaction_control` field that sets when the Anthropic Python SDK tool runner summarizes history, is lowered from its 100,000 default to 5,000 in the Claude Cookbook tutorial of November 24, 2025.

```python
compaction_control={"enabled": True, "context_token_threshold": 5000}
```

With that value, compaction triggers automatically after several support tickets. The aim is for Claude to keep completion summaries, discard detailed tool results such as full knowledge base articles and drafted response text, and start fresh on the next batch. This is SDK-based compaction (SDK 0.74.1 or later), and server-side compaction is recommended for Opus 4.6.